When a GitHub organization's address falls under `*.ghe.com`, the way to connect it to Claude Tag is to register it exactly as you would register a GitHub Enterprise Server host. Those addresses identify GitHub Enterprise Cloud with Data Residency. Although the product name says Cloud, Claude Tag uses the Enterprise Server host registration for it.